**Migration note: dropping the Files beta header in a Go service**

Some Go services were written while the Claude Files API was still in beta, and their requests carry the header value `files-api-2025-04-14`. The Files API, which stores uploaded files so that message requests can refer to them by ID, has since left beta. Current code in the Claude API Go SDK reaches it through `client.Files` and sends no beta header.

Check the dependency first. Header-free access through `client.Files` needs version 1.65.0 or later of the Go SDK, so a module pinned to an earlier release has to be upgraded before the calls are changed.

Next, confirm the names at each call site. Uploads go through `client.Files.Upload`, which takes an `anthropic.FileUploadParams` struct; `New` and `Create` are the wrong names here. The remaining methods on `client.Files` are `List`, `Delete`, `Download` and `GetMetadata`.

Finally, review any code that reads a file's expiry, because the header affects what comes back. A request that still sends `files-api-2025-04-14` receives the expiry value only when one was set on the file. The recommended path is `client.Files` with no header. In the SDK's file metadata, `ExpiresAt` is a `time.Time`, and it holds the zero value for a file that has no expiry, so Go's standard check separates the two cases:

```go
// meta is the value returned by client.Files.Upload
if meta.ExpiresAt.IsZero() {
    fmt.Println(meta.ID, "has no expiry")
} else {
    fmt.Println(meta.ID, "expires at", meta.ExpiresAt)
}
```

The migration is finished when the SDK is at 1.65.0 or newer, every file operation goes through `client.Files`, and no Files request adds the old header.